The `build-zoom-contact-center-app` skill, part of the partner-built Zoom plugin for Claude, offers implementation guidance for Zoom Contact Center on three surfaces. The first is Contact Center apps that run inside the Zoom client, which follow the Zoom Apps SDK path. The second is web channel embeds, covering chat, video and campaign. The third is the native mobile SDKs for Android and iOS.